Marek administers laptops for a university research lab. He wants every programmer there to use the coding assistant under the lab's organization, with no option to skip the login. He searches the admin screen for a switch that forces it.

No such switch exists. According to Anthropic's changelog of November 20, 2026, which covers the beta that added Claude Code to the Enterprise Admin Console, the console can't require developers to sign in from Claude Code. An admin can require sign-in another way, with a settings file on a developer's computer. That route has a cost: the settings file stops Claude Desktop on the same computer. Marek has to decide machine by machine. Where he places the file, sign-in is required and Claude Desktop stops; without it, the console alone leaves signing in up to the developer.